The owner of a small electronics shop in Lima spends his evenings answering buyers who message him to ask about stock and haggle over prices, and he wonders whether every seller in the region is this swamped. Anthropic's case study on Zapia describes the same pattern. It states that over 70% of consumer transactions in Latin America involve WhatsApp, with buyers writing to sellers directly to ask questions and negotiate purchases. The case study calls this convenient but notes that it creates inefficiencies, because businesses struggle to keep up with high message volumes. The startup BrainLogic launched Zapia, an AI assistant that uses Claude on Google Cloud, to streamline these message-based commerce interactions.